**Two Zoho Books entries, one unauthorized: is it connected?**

An owner may have a live Zoho Books connector of their own while a second entry, `small-business:zoho-books`, is unauthorized. Anthropic's small-business plugin treats this situation as connected, and its month-end-prep skill directs Claude to make calls through the owner's entry. The export-based fallback is reserved for the case where every Zoho Books entry fails to work. This follows the rule in `shared/connector-neutrality.md` named "One connector, two registrations".